**Any effect on completed filings once Intuit added Claude to TurboTax?**

Intuit observed an increased conversion rate for successfully completed federal tax filings after it powered TurboTax's federal tax explanations with Claude. Anthropic's case study on Intuit calls this "a win-win for customers and Intuit" and says the integration drove more customers to successfully file their taxes in 2024. It doesn't state the size of the increase. The conversion result came alongside higher customer ratings for helpfulness compared with earlier experiences that Claude didn't power.